**`JsonObject.toJsonValue()` helper**

`JsonObject.toJsonValue()` is a private extension function defined in the example Kotlin client for the Model Context Protocol (MCP), a client that uses protocol version 2025-11-25. It converts a kotlinx.serialization `JsonObject` into an Anthropic SDK `JsonValue` by way of Jackson. The object is rendered as a string, parsed into a tree by `ObjectMapper.readTree`, and passed to `JsonValue.fromJsonNode`. The client calls it on a tool's schema properties when it prepares tool definitions for Claude.

```kotlin
private fun JsonObject.toJsonValue(): JsonValue {
    val mapper = ObjectMapper()
    val node = mapper.readTree(this.toString())
    return JsonValue.fromJsonNode(node)
}
```